# Decision guide: pull requests from forks and the Claude Security action

An external branch is a pull request branch that lives in another repository, such as a fork. The Claude Security plugin's GitHub Action treats these branches with suspicion, and a maintainer has four possible responses.

**Keep the default.** The job fails for an external branch. The plugin's CI guide gives the reason: the author needs no push rights, yet could steer the scan into running the branch's code and spending your model credential.

**Bring the change inside.** This is the route the guide calls better. A person with write access reads the change and opens a pull request from a branch of your own repository.

**Allow external scans.** The input `dangerously_scan_external_branches: true` lets the action go on, and it does so for every external branch. The guide does not encourage this setting and limits it to cases where a person with write access trusts the submitter.

**Skip the job for forks.** The guide says not to do this. A skipped job counts as passing, so a required check would be satisfied. The warning belongs to a list of ways to stop a required check from turning green on a commit whose scan failed. That list also says not to re-run an older run after a change of base branch, and to push a commit after a force-push of the base branch or a change of base made with `GITHUB_TOKEN`.

Two precautions accompany external branches. GitHub's settings "Send write tokens to workflows from pull requests" and "Send secrets to workflows from pull requests" should stay off. Your own steps that come before the action run for an external branch too, so each install or sign-in step needs this condition:

```yaml
        if: github.event.pull_request.head.repo.full_name == github.repository || !github.event.pull_request
```